Can the worker profit beyond the fee, or lose money on the engagement? That question about financial risk sits alongside four others on the economics of a proposed arrangement. They cover the pay basis (hourly, daily or fixed project fee), who supplies equipment, tools or software, whether the person works for other companies or exclusively for this one, and whether the person has a business entity (LLC, S-corp, sole proprietor). Claude is directed to ask all five during intake by the worker-classification skill in the employment-legal plugin of Anthropic's claude-for-legal repository.